**Release checklist: moving a code execution workload to a different Claude model**

Use this list before changing the model ID in a service that relies on the code execution tool, the sandbox where Claude runs Bash commands and edits files.

- [ ] **Ask the Models API about the target model.** Read `capabilities.server_tools.code_execution.supported`, which shows ahead of any request whether the model accepts the tool. Skip the top-level `capabilities.code_execution` for this step, because it describes something else: whether sandbox code can call the request's other tools.

- [ ] **Match the deployment to a supported platform.** Code execution is stable on four: the Claude API, Claude Platform on AWS, Claude Models on Google Cloud (Anthropic managed), and Microsoft Foundry (hosted on Anthropic).

- [ ] **Apply the Claude Mythos Preview exception if relevant.** With `claude-mythos-preview`, code execution is supported on the Claude API and Microsoft Foundry.

- [ ] **Review the tool version pinned in the code.** An older version that works today is not promised to remain compatible with newer models. Check the current tool versions and API support, and prefer the newest version the service can handle. The current versions are `code_execution_20250825`, `code_execution_20260120` and `code_execution_20260521`.

- [ ] **Update the tool entry.** A service moving to the newest current version would send this argument in the Python SDK:

```python
tools=[{"type": "code_execution_20260521", "name": "code_execution"}]
```

- [ ] **Record the outcome.** Note the model ID, platform, capability value and tool version in the release ticket so the next upgrade starts from known values.